# Adding a Second Agent to a Sandbox You Already Have

Claude Managed Agents separates the agent (model, tools, system prompt) from the environment (the sandbox it runs in), and one environment can serve several agents. In this walkthrough a team adds a changelog-writing agent that will run in the environment their triage agent already uses.

**Write only the agent.** The new file is `agents/changelog.md`. Its YAML frontmatter takes `name`, `model`, `tools`, `mcp_servers` and `skills`, and the Markdown below the frontmatter is the system prompt. Environments normally get their own file under `environments/<name>.yaml`, but none is written here, because applying one would produce a second environment. The team uses the existing `env_...` ID wherever an environment must be named: in runtime code, and in `environment_id` if a deployment file is added later.

**Preview, then apply.** The `ant` CLI syncs definitions to the platform:

```sh
ant apply --dry-run -v agents/changelog.md
ant apply agents/changelog.md
```

The first command prints the complete plan, field by field, and alters nothing. The second asks before creating the agent, and running it again after a prompt edit updates that agent. The file is named on purpose. Given `.` or a directory, `ant apply` walks the tree and creates whatever resembles a resource, including a Claude Code plugin's `agents/*.md` and `skills/*/SKILL.md` files.

**Record the ID.** `ant apply` stores IDs in `claude-lock.json`, keyed by the path printed in the plan, so the new agent's ID is at `resources["./agents/changelog.md"].id`. The team copies that value once into the application's config or environment variables, which keeps the running app independent of the lockfile. The lockfile itself is committed beside the definitions; if it is lost, the next `ant apply` creates duplicates.